An agent update in Claude Managed Agents preserves any field that is omitted and treats the others by type. Scalars are replaced: `system` and `description` can be cleared with `null`, while `model` and `name` are mandatory. The array fields `tools`, `mcp_servers` and `skills` are fully replaced, so omitting one preserves it and passing `null` or `[]` clears it. The `metadata` field merges per key, and setting a key to `null` deletes that key.